**Marking a fast tool's outcome explicitly**

A lookup tool returns in a second, and the developer wants its result to state plainly whether it succeeded. The Claude Messages API permits this on the very first result of any application-run tool, with no wait tool needed for that call. Success is `status: "completed"` and an error is `status: "failed"`. Requests meant for batch processing have to omit the field entirely, since `status` isn't accepted on a `tool_result` block in a batch.